After filling in what looked like every required field, a developer at a bicycle manufacturer clicked save and got an error. One storage setting for the internal warranty-notes assistant had been left blank because the form didn't seem to insist on it.

That setting is **Safety Case and Transcript storage**, which says where Anthropic sends Transcripts and Safety Cases for the team to read. Enterprise Frontier Safeguards (EFS, in beta) on Claude Platform on AWS requires a bucket there, whatever the optional label in the Claude Console suggests. With the setting empty, the save might fail, or it might leave Anthropic Human Review (review by a small Anthropic team) on. The fix is to select the bucket and then save.

Two cases call for the Anthropic account team. If the setting isn't displayed, contact them before saving. If the Claude Console refuses the bucket, contact them before connecting a different one.